A debate-practice app has separate owners for its prompts, its tools and its chat history. The lead developer wants each lost-cache report sent automatically to whoever owns the part that changed.

Cache diagnostics on the Claude API supports this through `cache_miss_reason.type`, which takes six values. Four of them point at a part of the request:

- `model_changed` concerns `model`.
- `system_changed` concerns `system`.
- `tools_changed` concerns `tools`.
- `messages_changed` concerns `messages`.

These four also include `cache_missed_input_tokens`, an estimate of the input tokens after the divergence point, which helps rank reports by size. The other two, `previous_message_not_found` and `unavailable`, mean that no comparison was produced. They locate no divergence, so the routing code needs a separate path for them and should read the token estimate only for the `*_changed` types.